# Steering tool calls on Claude Fable 5.2

Much of a Claude Fable 5 integration survives the change of model ID from `claude-fable-5` to `claude-fable-5-2`. The API surface, tokenizer, context window, output limits and always-on adaptive thinking are the same. The breaking changes include thinking blocks that edits to earlier turns invalidate, thinking blocks that Claude Fable 5 can't read, the rejection of `computer_20251124` outside Amazon Bedrock, and the subject here: forced tool choice.

The `tool_choice` parameter tells the model whether it may, must or must not call a tool.

| Type | Claude Fable 5 | Claude Fable 5.2 |
|---|---|---|
| `auto` | Accepted | Accepted |
| `none` | Accepted | Accepted |
| `any` | Accepted | 400 `invalid_request_error` |
| `tool` | Accepted | 400 `invalid_request_error` |

The token counting endpoint applies the same rejections.

Without forcing, instructions do the work. Leave `tool_choice` at `auto`, name the tool in the instruction, and set `strict: true` on the tool so that the call conforms to its schema. Where a tool existed only to yield schema-valid JSON, switch to JSON outputs. Organizations with customer-managed encryption keys have neither strict tool use nor JSON outputs on Claude Fable 5.2; they rely on `auto` and the instruction, omit `strict`, and validate tool input in code.

Sometimes an application needs one particular call right now. On platforms that offer mid-conversation system messages, append one after the latest `user` turn:

```text
A call to lookup_inventory is required for this turn. Open your response with it.
```

The message names the tool, marks the call as required for the turn, and asks for it first. Appending leaves earlier turns untouched, which preserves their prompt cache hits and thinking blocks.